Reviewing a colleague's agent definition, cloud administrator Hana sees a single IAM role in it. She concludes that every session of the agent is locked to that role and that the sandbox, where the session works, runs under it as well.

Both conclusions are wrong for Claude Managed Agents on Amazon Bedrock (beta). The `execution_identity` sent to `POST /anthropic/v1/agents` names the IAM role in her account that a session of this agent can take when its create-session request names no role. It serves as a fallback and places no limit on the roles of the agent's sessions, so a create-session request can name another role.

The field is also not the execution role of the session's sandbox. That separate role is the one that must be able to list and read an S3 folder of skills mounted into the sandbox, for example.